**Recording the outcome of a web fetch in a request**

The outcome of a web fetch has two possible shapes in the input messages of Claude's beta Messages API (`POST /v1/messages`). Fetched material is represented by a `web_fetch_result`, and a failure is represented by a `web_fetch_tool_result_error` with an `error_code`. Whichever applies goes into the required `content` field of a wrapper block in a user message. That wrapper also needs a `tool_use_id` string and may add `cache_control` or `caller`. Its `type` is `web_fetch_tool_result`.